Freezing an environment while its sessions keep going is possible in Claude Managed Agents (beta). A developer might want this when agents are still at work in existing sessions but the environment should accept no more changes. The operation that makes it read-only and lets those sessions continue is archiving, written in the Anthropic Go SDK as `client.Beta.Environments.Archive`.

```go
// Read-only from here on; existing sessions continue
if _, err := client.Beta.Environments.Archive(ctx, environment.ID, anthropic.BetaEnvironmentArchiveParams{}); err != nil {
    panic(err)
}
```